Listing the shortcuts saved in the Claude in Chrome extension, and starting them, used to be possible through two tools built into Claude Code. Release 2.1.319 took those two tools out of the built-in Claude in Chrome tool set. The removed tools were named `shortcuts_list` and `shortcuts_execute`.